A review grid is only useful if a given column carries one meaning from the first document to the last, and unconstrained free text tends to drift away from that. To hold columns steady, each one in Anthropic's corporate-legal tabular review gets a type limiting how it can be answered, chosen from `verbatim`, `classify`, `date`, `duration`, `currency`, `number` or `free`. This seven-type column system is defined by the `tabular-review` skill in the `anthropics/claude-for-legal` repository.